**Where should a policy-gated custom tool run when I self-host?**

*We're designing a self-hosted Claude Managed Agents setup, and one custom tool needs `always_ask`. Serving it from inside the sandbox would be simplest. Any reason to avoid that?*

Yes. Serve that tool from a process the sandbox can't reach. The same advice covers custom tools that need `auto`. Both are permission policies in Claude Managed Agents (beta), and a permission policy governs only whether the model's call to the tool goes ahead. Code on the same host, including the agent's `bash` commands, can get around the policy by going straight to the tool's code or credentials. Placing the tool in a process beyond the sandbox's reach removes that direct route.